**Q: My understanding is that accepting the EFS terms is just paperwork and nothing changes until I enable a workspace. Right?**

That's mistaken. Getting access to Enterprise Frontier Safeguards (EFS, in beta on Claude Platform) doesn't turn EFS on for any workspace, but accepting the terms does turn on the Compliance API, which begins recording activity.

The change can reach past the organization you accept for. The Compliance API also turns on for any other eligible organization linked to your profile in the Verification Portal (portal.anthropic.com), and an organization that's linked to that profile after you accept can get it too. There's no self-service off switch either: in a Claude Console organization that has EFS, you can't turn the Compliance API off yourself. Review your linked organizations before accepting.